**Hand and wrist hallucinations in Nano Banana 2**

Nano Banana 2 (Gemini 2.5 Flash Image) hallucinates hands and wrists when a subject holds a partially occluded prop, the QuickDesign skill in anthropics/claude-plugins-community warns. The failures it lists are severed wrists, six-finger grips, floating hands and props phasing through fingers. One mitigation is a two-hand pose when a single-hand grip keeps failing, since the skill says the model handles two-hand grips far more reliably. Others are explicit contact verbs ("palm wrapped around the heel, fingers gripping the toe") and an anatomy guard clause, a prompt line stating what correct hands look like.